The `data_refreshed_at` field shows how far complete data extends in a response from Claude Platform's Usage and Cost Analytics API (beta). New activity typically lands within 4 hours, and in some cases it takes up to 24. If no data has landed for any part of the requested range, the field is `null` and `data` is empty. That combination says the numbers aren't in yet, and it shouldn't be read as zero spend.